**Porting checklist: pointing an onboarding tool at a Claude Enterprise organization**

An internal tool invites employees to a Claude Console organization through Anthropic's Admin API, which manages an organization under `https://api.anthropic.com/v1/organizations/*`. The company now wants the tool to serve its Claude Enterprise (claude.ai) organization too. Four things need attention.

1. **Replace the credential.** Enterprise calls use a scoped key that the primary owner creates in claude.ai with the matching scopes, not an `sk-ant-admin` key. Custom-role reads, for example, use `read:members`.

2. **Rebuild the role picker.** The Console list has `user` (Playground only), `claude_code_user` (adds Claude Code), `developer` (adds managing API keys), `billing` (adds managing billing) and `admin` (everything the others have, plus managing users). Enterprise organizations use a different set of roles, and the API can assign just two there: `user` and `managed`. Offer only those two for Enterprise invites.

3. **Keep what carries over.** Members, invites, and the beta usage and cost analytics endpoints are available to Enterprise organizations, called with the scoped claude.ai key.

4. **Consider the Enterprise additions.** Groups and group members can be read and written. Custom roles can be read. Spend limits and the Claude Enterprise Analytics API are available as well. An early-access preview also lets some Console organizations manage spend limits with their admin credential.

Current SDK releases expose these endpoints under `client.beta.organization`, with the accessors `.rbac_groups`, `.rbac_roles`, `.spend_limits` and `.analytics`. The `.analytics` accessor is shared: `.analytics.usage` and `.analytics.cost` belong to the Usage and Cost Analytics API, which is separate from the Claude Enterprise Analytics API.